Imagine a settings slider that runs from 0 to 2 and feeds its number straight into Claude API calls. On API version `2023-06-01`, the upper half of that slider produces 400 validation errors, because the field it fills, `temperature`, must stay within 0.0-1.0. Capping the slider at 1.0 fixes this for models that take the parameter. It does not help on models where `temperature` has been removed, such as Claude Opus 5.6 or Opus 4.8, or on API version `2026-10-21`, where no model accepts it.